**Q: My understanding is that once our Claude Tag runners sit behind a self-hosted Agent Proxy, every token on them is useless without the proxy. Is that correct?**

Only partly. Runners are what run sessions inside your network in a self-hosted environment, and the self-hosted Agent Proxy (public beta) is the proxy you run to carry those sessions' outbound traffic. By default, runners behind the proxy and their sessions hold tokens that work only through a self-hosted Agent Proxy for their environment.

That doesn't cover everything on the runner. Some tokens there also work without the proxy, and the secret a runner starts with is one example. Don't assume that a credential found on a runner is tied to the proxy.